To stop repeated lines in a live preview pane, the developer of a website builder threw away every streamed chunk that Claude Opus 5.5 had sent before. The preview looked right, but the saved HTML files lost their opening half.

The cause is how Resumable Messages (beta, header `resumption-2026-10-08`) stream a continued turn. A resuming request, the one that sends back the resumption token, streams the incomplete block again from its start and flags that repeated output with `replayed: true`. The skipping belongs in the display only: leave out what the user has already seen. The block itself, the copy that gets saved, must be assembled from every delta of the stream, replayed ones included. Because the block comes again from its beginning, the app never joins two parts of a block. A completed block arrives in `content` with all of its output from every request.